A hackathon at Grace's fintech company will triple the number of people using Claude Code at once, and the gateway she operates already queues requests at lunchtime. She needs more simultaneous capacity by Friday.

Claude apps gateway gives her two options. She can add replicas, which are extra running copies of the gateway, each sending at most 256 requests upstream at once by default. Or she can raise the limit on each replica by setting an environment variable on the gateway container to a whole number from 1 to 65535, then restarting the container:

```bash
BUN_CONFIG_MAX_HTTP_REQUESTS=512
```

The startup log line containing `upstream requests:` shows the limit in effect. Grace should watch memory when she changes the limit, because every open request holds memory in the gateway process.